When several scvi-tools models run one after another on a GPU, the cache can be cleared between them and memory use can be watched. Allocated memory is read with `torch.cuda.memory_allocated()`, cached memory with `torch.cuda.memory_reserved()`, and the clearing itself is done by `torch.cuda.empty_cache()`. All three are PyTorch functions, listed under memory management in `environment_setup.md`, part of the scvi-tools skill in Anthropic's Bio-Research plugin.